Duc Akhtar administers Claude Code for his organization and has set how long old session data is kept. Developers can have their own settings, and he wants the organization's number to act as an upper bound that nobody's personal setting goes past.

Claude Code 2.1.304 changed how mods' `settings.read` hooks work in a way that allows this. A `settings.read` hook now receives each settings layer and rewrites the merged settings. A managed mod can therefore turn an organization's setting into a ceiling. This includes `cleanupPeriodDays`, the value the retention sweep uses. Duc's managed mod can look at every layer, including the organization's, and write a merged `cleanupPeriodDays` that never exceeds the organization's figure, so the sweep runs with that capped value.